**Q: I keep seeing "Turf" in the Claude plugin marketplace. What is it?**

Turf is an infrastructure-as-code tool, meaning that you describe infrastructure in configuration files and the tool creates, changes or removes it to match. Its listing in the Claude marketplace, at claude.com/marketplace/plugins/turf, describes it as a "self-hosted, autonomous infrastructure-as-code tool, built on OpenTofu." OpenTofu is the foundation underneath, and Turf works with Terraform-compatible configurations. It is offered as a plugin that you add to Claude, after which you can plan, apply and destroy those configurations from Claude Code. The Turf component that comes with the plugin runs on your own computer.